**Q: If an owner connects our Slack Enterprise Grid to Claude Tag, do we get all of its workspaces, or only ones connected individually?**

A Slack Enterprise Grid groups several workspaces under one company. While your organization has an active connection to a Grid, it also owns every workspace in that Grid that no other organization has connected. A workspace that another organization connected isn't covered.

Owning a workspace differs from having it set up. Once such a workspace is set up, meaning that Claude Tag holds a settings record for it, the Claude Tag API (beta, Claude Enterprise organizations only) treats it like any other workspace. The Grid itself isn't a resource of the API and has no ID in it.